**Q: I'm typing a claude-for-manufacturing geometry estimate by hand. What goes in the Model fields when there's no CAD model?**

Three Model fields are required on every estimate: `origin`, `cad_backend` and `document_integrity`. For a typed estimate, `origin` is `hand_entered` and `cad_backend` is `none`. The backend's other value is `fusion`, and `none` also applies on `customer_step` when the STEP file was read as text without CAD.

On `hand_entered`, both `document_ref` (the new Fusion document the model lives in) and `generated_at` are null. `model_checks` may be null as well. When present, it holds the bounding box and volume read back from the model, plus the hand calculation they were checked against, each with its unit.